Mei built a small job for her e-commerce team that downloads the same message from Anthropic every hour and compares it with the previous copy, in case the wording or the date gets edited. After weeks of running, the job has never found a difference.

It never will. The message is a compliance review notice, the `BetaComplianceReviewNotice` object in the beta Compliance API of the Claude API, and a notice doesn't change after Anthropic sends it. Notices are messages to an organization about its review cases or about the organization as a whole, such as a warning, a question, or a request to respond by a date.

Mei can read a given notice once with `GET /v1/compliance/review/notices/{notice_id}` and drop the hourly comparison for that ID, because fetching it again returns the same notice. An Admin API key with the `read:compliance_review_cases` scope can call the endpoint.